At least three to four sentences is the length to aim for when explaining a tool to Claude in the Claude Messages API, and a complex tool deserves more than that. A one-line explanation falls short of this target. The effort pays off because this plain text does more than any other part of a tool definition, whose remaining parts are `name`, `input_schema` and `input_examples`. The field that holds the text is `description`.